Each month, the bookkeeper of a home-repair marketplace asks what Claude cost, and each month a developer copies figures by hand. She wants a Python job to fetch them, and has found two sets of endpoints that look alike.

Both are real routes to an organization's usage and cost data. The Usage and Cost Analytics API is in the SDK as `client.beta.organization.analytics.usage` and `client.beta.organization.analytics.cost`, and it serves Claude Console organizations and Claude Enterprise organizations alike. The older Admin API reports are legacy but still supported:

```
GET /v1/organizations/usage_report/messages
GET /v1/organizations/cost_report
```

The SDKs do not include those two, so they require raw HTTP against `https://api.anthropic.com`. Since her job is new and she wants to stay within the Python SDK, the `.analytics.usage` and `.analytics.cost` accessors fit. An existing script that calls the older reports over HTTP can keep running.